**Q: I assumed the best method was to have Claude summarize each discovery file separately and then stitch the summaries together myself. Is that right?**

That approach misses the main benefit. When you give Claude the discovery documents for a case, it can identify patterns across the entire record, not just summarize individual files. Suppose a vendor blames a client's slow feedback for its missed milestones. The contract holds the response deadline, the email threads show the actual response times, and the milestone dates appear elsewhere in the record. Claude can connect those pieces when it has the documents that contain them, whereas a summary of one file covers only that file. Verify any document numbers, dates and quotes Claude cites before relying on them in a filing.